**Adaptive thinking and the default thinking state on the Claude API**

Thinking is the reasoning Claude does before it responds or between tool calls. It is especially valuable for complex multistep reasoning and for reflecting after a tool has returned. Adaptive thinking lets Claude itself determine when reasoning is needed and how much to do. A request asks for it with this setting:

```text
thinking: {type: "adaptive"}
```

Support covers Claude 4.6 and later models as well as Claude Mythos Preview. Agentic work is where to use it: complex coding, tool use over many steps, and long-horizon agent loops.

Two things increase how much Claude reasons under adaptive thinking: a higher effort level (set through the `effort` parameter) and a more complex query. An easier query may get a direct answer, although the frequency differs between models. Claude Fable 5.2 and Claude Mythos 5.2, for instance, think ahead of almost every reply once effort is `high` or above.

Leaving out the `thinking` parameter (`Thinking` in the C# and Go SDKs) does not mean the same thing everywhere:

| Model | Thinking when the parameter is omitted |
| --- | --- |
| Claude 5 and later, Claude Mythos Preview | On |
| Other models | Off |

For models in the first row, a response can open with `thinking` blocks. Client code should therefore pick content blocks by their `type` instead of their position, and `max_tokens` needs room for the thinking. Whether you can switch thinking off at all, and at which effort levels, depends on the model.